**I assumed JuzPost needs a paid subscription before it does anything. Is that right?**

No. The Claude marketplace listing for the JuzPost - Social Media Scheduler plugin describes JuzPost as a "Free social media scheduler with low-cost paid plans." By that description, the scheduler is free and paid plans exist alongside it. The words "free" and "low-cost" are the listing's own characterization of the pricing. The same listing says the plugin lets you schedule and publish posts from Claude to YouTube, Instagram, Facebook, TikTok, X, LinkedIn, Pinterest, Bluesky, Threads, Tumblr and WordPress.